`Model.ClaudeOpus5_6` is the constant for Claude Opus 5.6 in the Anthropic C# SDK, and four more SDKs have a counterpart. Go exposes `anthropic.ModelClaudeOpus5_6`, Java exposes `Model.CLAUDE_OPUS_5_6`, PHP exposes `Model::CLAUDE_OPUS_5_6`, and Ruby exposes `Anthropic::Model::CLAUDE_OPUS_5_6`. Each one goes in the model field of a Messages API request. Python and TypeScript code can pass the string `"claude-opus-5-6"` there.